A product counsel at a social app company is reviewing a proposed feature that would nudge users through hidden cues, and she wants a quick list of what Europe bans outright before she reads the statute.

The `/ai-inventory` skill from the ai-governance-legal plugin in anthropics/claude-for-legal gives her summaries of the EU AI Act Article 5 prohibited practices. The list includes subliminal or deceptive techniques that materially distort behavior; exploiting vulnerabilities such as age, disability or socio-economic status to materially distort behavior; social scoring by public authorities that leads to detrimental treatment; scraping facial images from the internet or CCTV to build databases; and predictive policing based solely on personality traits.

These are summaries and not definitive text. The skill tags them `[verify against current AI Act text — Article 5]`, so she still checks the feature against the current wording of the Act.